The tres-invoice-bill-matching skill in the TRES Finance plugin for Claude Code recognizes three supported ERPs through the `integratedApp` field of the TRES API. Xero appears as `XERO`, QuickBooks Online as `QUICKBOOKS`, and NetSuite as `NETSUITE`. If a value outside this list turns up, the skill points to a schema call that confirms the enum:

```
introspect("IntegrationsQueryNode")
```